An integration engineer is building a small HTTP wrapper for his team's Amazon Bedrock calls. He has request signing working and now needs to know which Anthropic-specific headers to attach when he asks for the list of agent sessions.

For List Sessions on Amazon Bedrock, part of the Managed Agents beta, the reference curl request sends two such headers. One sets the API version and the other names the beta:

```bash
-H 'anthropic-version: 2026-10-21' \
-H 'anthropic-beta: managed-agents-2026-04-01'
```

The two dates differ and belong to different headers: `2026-10-21` is the value of `anthropic-version`, while `managed-agents-2026-04-01` is the value of `anthropic-beta`. Both headers are marked optional for this endpoint. His wrapper can attach both to the GET request for `/anthropic/v1/sessions` to match the reference request.